A graduate student, Tomasz, has just joined a lab's shared analysis repository. He has edited several scripts, some staged and some not, and he is unsure how to word a commit message so that it looks like everyone else's.

The `/commit` command from Anthropic's Commit Commands Plugin for Claude Code writes the message and makes the commit. He types:

```bash
/commit
```

The command works through six steps:

1. It analyzes the current git status.
2. It reviews both staged and unstaged changes.
3. It examines recent commit messages to match the repository's style.
4. It drafts an appropriate commit message.
5. It stages the relevant files.
6. It creates the commit.

The third step answers his worry about wording, since the lab's own recent history guides the draft. The second and fifth mean that his unstaged edits are considered too, without him staging them by hand first.